**If I share a Claude Code cloud session, people only see the back-and-forth messages, right? Not the terminal output?**

No, they see much more than the messages. A shared Claude Code cloud session or Remote Control session shows the conversation so far together with Claude's tool calls and their results. That covers your prompts, images you added, the names of files you attached, and Claude's replies and thinking. It also covers the contents of files that Claude read, wrote or edited, and every command that you or Claude ran, output included. Credentials are not hidden: a key or token that shows up in a message, a file or command output is readable by recipients. If a command printed a token during the session, leave the session's visibility set to **Private**.